# Questions about hosting an OpenTelemetry collector for Claude for M365

Claude for M365, the Claude add-ins for Excel, PowerPoint, Word, and Outlook, exports telemetry from each user's browser directly to the collector named in `otlp_endpoint`. Custom collectors are available to Claude Enterprise organizations and to direct-provider deployments on Amazon Bedrock, Google Cloud Vertex AI, Microsoft Foundry, or an LLM gateway.

**Can I test with an `http://` address?**
Mostly not. Browsers block the add-in's requests to most `http://` addresses. An address on the user's own machine, like `localhost`, works in some browsers and fails in others.

**Can the collector stay on our internal network?**
It may receive nothing there. The add-in comes from the public internet, and browsers can refuse its requests to a host in a private IP range such as `10.0.0.0/8`. The task pane gives no message, so verify in the browser's developer tools that exports arrive.

**What if they do not arrive?**
Give the collector, or a relay in front of it, a public IP address. A firewall can still control who reaches it, and it should insist on the authentication header that you set with `otlp_headers`.

**How does a direct-provider deployment send that header?**
One way is a bootstrap endpoint, which returns the keys in its JSON body:

```json
{
  "otlp_endpoint": "https://otel-collector.example.com",
  "otlp_headers": "Authorization=Bearer <token>"
}
```

**How do I tell whether the add-in itself rejected the address?**
The add-in refuses malformed addresses, and the task pane stays silent about that as well. Look in the task pane's browser console, where a refusal produces one warning starting with `[claude] Telemetry collector not used`.